**`400` with and without an error string at `/v1/oauth/revoke`**

`400` from the Claude Platform OAuth (beta) revocation endpoint usually comes with a string `error`. As a status-only refusal, it means a parameter exceeds its length limit: correct the request and don't retry. Status-only bodies might not be JSON, and if they are, `error` is an object. `501` (Anthropic turned the endpoint off) isn't retried either; contact support. Retry with backoff on `429` (too many failed requests from your IP address), `500` (processing failure; contact support if it keeps happening), and `503` (unfinished request).